**Q: I figured my Claude apps gateway could just pass standard Claude model IDs straight to Microsoft Foundry. Is extra model configuration really necessary?**

It is. Microsoft Foundry identifies models by deployment names that an administrator chooses, not by canonical model IDs. A gateway with a `foundry` upstream therefore needs a top-level `models:` block in `gateway.yaml` that maps each canonical model ID to the name of your deployment. The `models` section is the gateway's admin-curated model list, and it holds per-upstream IDs. Although it counts as an optional section in general, you add it when using Microsoft Foundry, covering each canonical ID that you have deployed there.